Rules added to a system prompt for an earlier model may now leave an agent slower or more rigid. Anthropic's article "Building agents: When to fold subagents into your main agent loop" (October 22, 2026) suggests a way to find such rules, and notes that the check also works team by team: the DRI who owns a team's skills can apply it to those skills and to the team's tool descriptions. In both cases the Claude API skill to run is `/claude-api prompt-audit`.